# Questions and Answers: Claude Platform on AWS Clients in TypeScript, Go and C#

Claude Platform on AWS gives Anthropic-operated access to the Claude API through AWS infrastructure. Each SDK language has its own way to build a client for it.

**Which npm package does a TypeScript project need?**
It needs `@anthropic-ai/aws-sdk`, added with `npm install @anthropic-ai/aws-sdk`. The client class is a default import:

```typescript
import AnthropicAws from "@anthropic-ai/aws-sdk";

const client = new AnthropicAws();
```

**Does Go need a second module for AWS?**
No. Running `go get github.com/anthropics/anthropic-sdk-go/v2` is sufficient, because the AWS client sits under that module's path. Import it as `import anthropicaws "github.com/anthropics/anthropic-sdk-go/v2/aws"`. The constructor takes a context and a config struct: `anthropicaws.NewClient(ctx, anthropicaws.ClientConfig{})`.

**What does a C# project add?**
The package is `Anthropic.Aws`, installed by `dotnet add package Anthropic.Aws`. The client type is `AnthropicAwsClient`, instantiated as `new AnthropicAwsClient()`.

**Where do these clients get a region and workspace when none is passed?**
The values have to be available as constructor arguments or in the environment, as `AWS_REGION` and `ANTHROPIC_AWS_WORKSPACE_ID`. Neither falls back to a default.

**Do requests change once the AWS client exists?**
They don't. The client is used exactly as the regular `Anthropic()` client would be, including `client.messages.create(...)` and beta calls under `client.beta.sessions.*`. Model IDs remain the first-party strings, such as `claude-opus-5-6` and `claude-sonnet-5-6`. An `anthropic.` prefix marks an Amazon Bedrock model ID and should be left off.